# Multi-line status lines in Claude Code

Claude Code's status line displays the output of a user-configured script that reads JSON session data from stdin. That output is not limited to one row. Every output statement produces its own row: an `echo` in Bash, a `print` in Python, or a `console.log` in Node.js. A script that makes two such calls yields a two-row display.

Anthropic's multi-line example divides its information between identity and usage. The first row says where the session is running. It opens with the model name, taken from `model.display_name`, wrapped in square brackets and colored cyan. The directory name and the git branch follow. The second row reports consumption: a color-coded progress bar for context window usage, the percentage as a number, the session's estimated cost in yellow, and the duration.

The Bash version ends with these lines, where the variables already hold the parsed fields and color codes:

```bash
BRANCH=""
git rev-parse --git-dir > /dev/null 2>&1 && BRANCH=" | 🌿 $(git branch --show-current 2>/dev/null)"

echo -e "${CYAN}[$MODEL]${RESET} 📁 ${DIR##*/}$BRANCH"
COST_FMT=$(printf '$%.2f' "$COST")
echo -e "${BAR_COLOR}${BAR}${RESET} ${PCT}% | ${YELLOW}${COST_FMT}${RESET} | ⏱️ ${MINS}m ${SECS}s"
```

The branch segment is conditional. Its name comes from `git branch --show-current`, and the Bash script only runs that command after `git rev-parse --git-dir > /dev/null 2>&1` confirms a repository. Outside a repository, `BRANCH` stays empty and the first row ends at the directory name. The Python and Node.js versions reach the same result without the preliminary check. They run the git command inside try/except or try/catch with stderr suppressed, and leave the branch empty if it fails.